Moving from the Claude API to Amazon Bedrock changes how a model of the Claude 4.6 generation or later is named. `claude-sonnet-4-6` becomes `anthropic.claude-sonnet-4-6`, `claude-sonnet-5` becomes `anthropic.claude-sonnet-5`, and `claude-opus-5` becomes `anthropic.claude-opus-5`. Likewise, Claude Opus 4.7 and Claude Opus 4.8 are `anthropic.claude-opus-4-7` and `anthropic.claude-opus-4-8`. Apart from Claude Opus 4.6, whose ID keeps a `-v1` suffix, these models follow one Bedrock pattern:

```text
anthropic.claude-{name}-{major}[-{minor}]
```